To chase a puzzling bug, Ethan wants the exact payloads Claude Code exchanges with the Anthropic Messages API. He added the logging variable to his repository's project settings, and nothing showed up.

Claude Code ignores `OTEL_LOG_RAW_API_BODIES` in project and local settings. It takes effect from the shell, user settings or managed settings, and raw request and response bodies aren't logged until it is set in one of those:

```bash
export OTEL_LOG_RAW_API_BODIES=1
```

The bodies can contain the whole conversation history: the system prompt, every earlier user and assistant turn, and tool results. Enabling the variable therefore implies consent to everything the other `OTEL_LOG_*` content flags would reveal. One thing never appears, whatever else is configured: Claude Code always redacts Claude's extended-thinking content from these bodies.